**Q: Our incident-response helper streams Claude API replies, but on-call engineers sit through the diagnosis before they see which command to run. Can we fix that without cutting content?**

Reorder the output shape, meaning the response layout you specify in the prompt. Put what the engineer acts on at the start, here the recommended command, and let the diagnosis follow.

Claude writes output tokens in sequence, so whatever comes first in the shape is written first. With the action on top, the early tokens are useful, and the engineer isn't waiting for the end of the response to get it. An example in the prompt that shows the new order helps. Since this changes what Claude writes, check answer quality on your eval, the test tasks you compare versions with.